# Worked example: reading an OAuth app's credentials in the Claude Compliance API feed

A team registers an OAuth app, creates a client secret for it, later creates a second secret, and then revokes the first. An engineer wants to see these steps in the Claude Compliance API activity feed and sends:

```
GET /v1/compliance/activities?activity_types[]=platform_oauth_app_created&activity_types[]=platform_oauth_app_client_secret_created&activity_types[]=platform_oauth_app_client_secret_revoked
```

The steps correspond to these activities:

| Step | Activity `type` | `oauth_client_secret_id` |
|---|---|---|
| App registered | `platform_oauth_app_created` | not a field of this type |
| First secret made | `platform_oauth_app_client_secret_created` | first secret's ID |
| Second secret made | `platform_oauth_app_client_secret_created` | second secret's ID |
| First secret revoked | `platform_oauth_app_client_secret_revoked` | first secret's ID |

Each creation record means that the app gained a secret it can authenticate with. The revocation record means that the app can no longer authenticate with the secret named there.

Both secret activities carry two IDs. `oauth_app_id` is the tagged ID of the app that owns or owned the secret, and `oauth_client_secret_id` is the tagged ID of the secret. That second value only identifies the secret; it is not the secret. Matching it across records shows the engineer which of the two secrets was revoked.

The `platform_oauth_app_created` record answers a related question: which identity the app's back end uses. Its optional `operator_service_account_id` field is the tagged ID of the operator service account, the account that the back end authenticates as when it calls the Claude API. A null or missing value arises in two cases: no such account was set when the app was created, or the app uses Apple App Attest.